Hana maintains an open-source charting library on GitHub. An outside contributor forked the repository and sent a fix, the lint check failed, and the contributor asked why Claude hadn't picked it up the way it does for the core team.

The core team's pull requests are handled by PR Steward, a Claude Code feature. PR Steward skips two related cases: a pull request that comes from a fork, and a pull request whose author lacks write access to the repository. Either condition alone is enough, and the contributor's pull request comes from a fork.

On such pull requests, the failing checks are fixed and the review comments are answered by people. Hana can tell the contributor to correct the lint failure and reply to reviewers directly, or she can help with it herself.